Before letting his team rely on a conversational assistant for their numbers, an operations director at a bike-share company asks what actually happens between typing a question and getting an answer. His company keeps its ride data in ClickHouse Cloud, a fully managed analytical database, and the assistant in question is ClickHouse Agents, which is built into ClickHouse Cloud and powered by Claude.

The product's Claude Marketplace listing describes four stages. The agent first interprets the user's intent, working out what is being asked. It then plans steps. Next it calls tools, specifically the ones that the user has configured. Finally it returns the results to the user. For the director, the third stage is where his team's setup matters, since the tools the agent calls are those they configured.